`cleanupPeriodDays` is the Claude Code setting behind the retention sweep that deletes sessions from disk, after 30 days by default. It bounds how long a deferred tool call can wait. A call that a `PreToolUse` hook paused with `"defer"` in a `claude -p` run has no timeout and no retry limit, but its session stays on disk only until that sweep removes it.